**Moving a Python project from a 0.x SDK release to 1.x**

A project that upgrades the Anthropic Python SDK from a 0.x version to a 1.x version crosses a breaking release. At that boundary the client switched to httpx2, and a few minor breaking changes arrived with it, so the repository's migration guide is the place to check before upgrading. The release that drew this line was anthropic-sdk-python 1.0.0, published on 2026-08-20.